Continuous documentation engines, in Anthropic's guide "Scaling agentic coding across your organization," are agents that monitor code changes, understand architectural decisions, and automatically update technical documentation. The guide, whose insights date to August 2025, says these agents can keep API documentation, system diagrams, and runbooks in sync with the actual implementation.